A full day of engineering work is the yardstick that Anthropic uses when describing Claude's coding ability to Azure customers: problems that would typically take that long can, it says, be solved by Claude completing complex engineering tasks. Anthropic pairs this with the claim that its models stand at the forefront of skills in coding, math and reasoning. These statements, made without naming a model version, form the coding use case on the Claude in Microsoft Foundry page.